UKG Anywhere for Claude is a plugin listed in the Claude marketplace on claude.com. Its listing describes its job as bringing a company's HR and workforce data into Claude, and it names the UKG MCP server as the route that data takes. Through the plugin's skills, Claude can work with the employee directory, time off, pay statements and company documents held in UKG.